A database administrator wrote a check that Claude Code runs before every tool call. When it spots a risky command, it tells Claude to stop. In testing, Claude did stop, but the command ran anyway.

His check is a `PreToolUse` hook, which fires before a tool call, and it printed this JSON output:

```json
{ "continue": false }
```

The `continue` field defaults to `true`. Setting it to `false` makes Claude end its turn after the hook runs, but it doesn't block a `PreToolUse` tool call. To keep the command from running, the hook must also return `permissionDecision: "deny"`. With both, the call is blocked and the turn ends.

The field's reach is narrower in delegated work. When the hook runs inside a subagent, `continue: false` stops only that subagent.